Anthropic's August 19, 2026 test of tool search on Claude Sonnet 5 has a narrow scope. All runs of the 20-issue triage job answered 15 to 18 issues correctly, whether the added tool definitions were loaded or deferred. However, the agent's own two tools were always loaded and received every tool call. The tool search tool was never invoked, and neither was any catalog tool. The numbers therefore report the cost of carrying unused definitions.